The `events` list given to `client.beta.sessions.events.send(session_id, events=[...])` decides what a Python client delivers to a Claude Managed Agents (beta) session. An event with `"type": "user.message"` is a message for the agent, and one with `"type": "user.custom_tool_result"` is a custom tool's output. Both hold `content` as a list of text blocks.

```python
from anthropic import Anthropic

client = Anthropic()
session_id = "sesn_..."


def send_message(text: str) -> None:
    client.beta.sessions.events.send(
        session_id,
        events=[{"type": "user.message", "content": [{"type": "text", "text": text}]}],
    )
```